**Q: My worry is that moving from Claude Pro to the Team plan means giving up Pro perks like priority access when things are busy. That's the trade-off, isn't it?**

No, Anthropic described no such trade-off. The Claude Team plan, announced on May 1, 2024, includes all Claude Pro features, which Anthropic summarized as "Everything in Pro." The announcement named priority access during high-traffic periods specifically, along with early access to new features and greater usage rates, and it added "and more" to show the list was not complete. On top of the Pro features, the Team plan provides greater usage per user than Pro and adds administrative tools for managing users and billing.